A site owner who wants Claude to identify where customers drop away, put a cost on each leak (a place where customers are lost) and suggest changes needs Claude connected to the website and the ads in question. One plugin in the Claude marketplace is listed for that job, with findings based on what actually happened. Its developer is Flowganise Pty Ltd, and its name is Anry.